A `msg_...` message ID on a Claude API response is something a platform serving Enterprise Frontier Safeguards (EFS) customers should record. For every response that has such an ID, the platform logs it alongside the user profile ID of the customer the request was for. The resulting log can help the platform connect Safety Cases and Access Transparency records to a particular customer.